A rare-disease researcher worries that her condition has too few past trials to forecast from, although the same drug class has gone through phase 2 and phase 3 in a related disease. Anthropic's Clinical Trial Forecast skill allows for that in `registry.indications`, part of the project.json that Claude writes under the forecast_scope.md prompt. The trial's own indication comes first. Up to 2 others may follow, but only if they hold precedent trials the forecast needs, and a neighbouring indication where the same class ran phase 2 and phase 3 is the prompt's own example.

Each entry has `id` (snake_case), `name`, `aliases`, `ctgov_condition_query`, `key_endpoint_description`, `key_endpoint_keywords`, `reference_population` and `why`. The `ctgov_condition_query` is a ClinicalTrials.gov condition query, which must be specific enough that a pull stays in the hundreds.